**Where do I download the files listed in `generated_files`?**

*Q: A chat message from the Claude Compliance API has a `generated_files` array, and the IDs start with two different prefixes. Do I need to route them to different endpoints?*

No routing is needed. The generated-file endpoints, `/v1/compliance/apps/chats/generated-files/*`, accept every ID in that array, whether it looks like `claude_file_...` or `claude_gen_file_...`. Send all of them there when you want content or metadata.

If the ID in the path has a form these endpoints don't take, you get a 400 `invalid_request_error` that echoes the value, for example:

```text
Invalid claude_gen_file_id format: 'claude_chat_01H5CWunD7RpVJ5bHa8RCkja'
```